US, as an endpoint type for the Messages API on Claude in Amazon Bedrock, is an inference profile that routes across multiple regions in one geography. Five regions list it: `us-east-1`, `us-east-2`, `us-west-1`, `us-west-2`, and Canada Central (`ca-central-1`). Calgary (`ca-west-1`) does not, because it is Global only. Three of the five (`us-east-1`, `us-east-2`, and `us-west-2`) also carry the "In-region only" mark, meaning direct single-region routing without an inference profile. N. California (`us-west-1`) and `ca-central-1` lack that mark.